Before a quarterly review, a recruiting manager asks Claude for several things made from her team's hiring data: a chart, a flow diagram and a short slide deck. She would like them to share one visual style, preferably that of the system the data came from.

The Greenhouse plugin for Claude includes a skill called `brand` for this purpose. It gives anything shown beyond plain prose the Greenhouse look. The formats it covers are markdown tables, SVG and Mermaid diagrams, charts, HTML pages and artifacts, documents, slide decks and spreadsheets. Her chart, her diagram and her deck all fall within that list, and so would a spreadsheet or an HTML page. The plugin's marketplace listing describes the same feature as "Greenhouse's style on other visuals."